Five hundred questions sit ready in a test set for a ski resort's trail-conditions assistant, built on the Claude API, and the developer wants proof that the test code works before paying to run them all.

Two cheap runs supply that proof, and both belong before the first full pass of the eval (the automated test that scores the app's answers). The first is an oracle: the reference answers themselves, or a variant that should score near 100%. The second is a null baseline, such as empty output. Each has to travel through the entire pipeline, from the harness that runs the cases to the grader that scores them.

If the oracle does not pass, the harness or the grader is broken, and the full pass should wait until it is fixed. If the null does not fail, the grader is too lenient.